**Briefing: how the privacy-legal plugin keeps matters apart**

This briefing covers the separation rules in the matter-workspace skill, part of the privacy-legal plugin (Privacy Counsel Plugin) in Anthropic's claude-for-legal GitHub repository. A matter is one client engagement, stored in its own folder under a short name called a slug.

*When the rules apply.* The default state is off. In-house users have one client and run on practice-level context only, so they have no need for workspaces. For private-practice users the feature is turned on at the cold-start interview, the plugin's first-run setup, or by editing the `## Matter workspaces` section of the practice-level `CLAUDE.md`.

*Reading across matters.* The skill forbids Claude to read from one matter into another unless the practice-level `CLAUDE.md` has `Cross-matter context` set to `on`.

*Writing.* Before any change is written, Claude is to show the user what changed and get confirmation.

*Classification at intake.* Each new matter is given one of three confidentiality levels: standard, heightened or clean-team. Choosing heightened prompts extra care in cross-matter settings. The matter is also given a type from the privacy-legal list: PIA (processing activity), DPA review, DSAR, regulator inquiry, transfer-mechanism review, incident or other. The abbreviations stand for privacy impact assessment, data processing agreement and data subject access request.

*Unique names.* Slugs use lowercase letters with hyphens, as in `vendor-xyz-nda`. The `new <slug>` subcommand begins by confirming that the name is absent from both `matters/<slug>/`, where open matters live, and `matters/_archived/<slug>/`, where closed ones are kept. On finding a reused slug, Claude asks the user to choose another.